When engineering shows that AI speeds up code review, finance starts to picture automated report generation; when marketing succeeds with content generation, legal teams start thinking about contract automation. Ideas crossing between functions like this expand AI use organically past what was first planned, Anthropic says. For that reason, its Enterprise AI Transformation Guide advises designing pilots that expose possibilities outside their own immediate scope.